A concert-venue calendar agent should talk to the venue's own events server and to Claude, and to nothing else online. Its developer has been asking for this in the prompt and wants the network to enforce it.

On Google Kubernetes Engine (GKE) with Dataplane V2, the `cma-sandboxes` Helm chart for self-hosted Claude Managed Agents (beta) has an allowlist mode. Among the chart's values:

```yaml
egress:
  mode: fqdnGke
  fqdnGke:
    hosts:
      - api.anthropic.com
      - events.example.com
```

Connections are then limited to port 443 on those hosts. The mode differs from the default in one risky way: it has no blocked ranges, and it permits whatever address a listed name resolves to. Only hosts whose DNS the developer trusts belong in the list. A sandbox can still send data out inside DNS lookups, and clusters without this GKE setup have only the default mode.